**I found a small bug in anthropics/claude-code-base-action. Should I open my pull request on that repo?**

No. The GitHub repository anthropics/claude-code-base-action is an automated mirror of the `base-action` directory in anthropics/claude-code-action, and its README says not to submit pull requests or issues to the mirror. Contributions belong in the main repository, anthropics/claude-code-action. Report the bug at https://github.com/anthropics/claude-code-action/issues, or submit your fix at https://github.com/anthropics/claude-code-action/pulls. Since the mirror copies the `base-action` directory, that directory in the main repository is where the code you want to change lives. The mirror's README also sends readers to the main repository for documentation, at https://github.com/anthropics/claude-code-action#readme.